Game masters use a tabletop companion app to generate a tavern scene while five players wait at the table. Claude Opus 4.6 writes the scenes well, but the text arrives too slowly for live play, and the developer does not want to switch models.

Fast mode targets this case. Anthropic released it on February 7, 2026 for Claude Opus 4.6 to provide significantly faster output token generation. It is used through the `speed` parameter and was described as up to 2.5x as fast, so that figure is a ceiling.

Three conditions applied at launch. Fast mode was a research preview, it carried premium pricing, and access was through a waitlist. For the tabletop app, that meant joining the waitlist first and then deciding whether live scenes justified the higher price, while prep work done between sessions could stay as it was.